**Briefing: the always-required variables for the Zoom Meeting SDK in Unreal**

*Context.* The Zoom plugin, a partner-built Claude plugin in the anthropics/knowledge-work-plugins repository, includes a reference on environment variables for the Zoom Meeting SDK in Unreal. Three variables in it are marked "Yes" in the required column, and all three relate to signing.

*The credentials.* The SDK signing identity goes in `ZOOM_SDK_KEY`, and the server-side signing secret goes in `ZOOM_SDK_SECRET`. Neither is optional. To locate them, open Zoom Marketplace, select the Meeting SDK app, and go to App Credentials.

*The role.* `ZOOM_ROLE` supplies the signature role. An attendee is represented by `0` and a host by `1`. Unlike the key and the secret, this value is not copied from Zoom Marketplace, since the business logic of the app determines which role applies.

*Handling guidance.* The plugin's reference gives two notes:

- "Keep signing logic outside Unreal client."
- "Treat local config values as development-only and avoid committing secrets."

*In practice.* A team preparing an Unreal build would take the key and secret from App Credentials, place the signing logic somewhere other than the Unreal client, and have the app's logic choose `0` or `1` for the role. Any values the team keeps in local config would serve development only, and secrets such as `ZOOM_SDK_SECRET` would be left out of commits.